**Q: My understanding is that enabling web search on the Anthropic API leaves it up to Claude whether to search at all. Correct?**

Yes. As Anthropic described it at the May 7, 2025 launch, which covered Claude 3.7 Sonnet, the upgraded Claude 3.5 Sonnet, and Claude 3.5 Haiku, the model makes that call. When a request would benefit from up-to-date information or specialized knowledge, Claude uses its reasoning to determine whether the web search tool would help give a more accurate response. If searching would be beneficial, Claude generates a targeted search query, retrieves relevant results, and analyzes them for key information. It then writes a comprehensive answer with citations back to the source material.